**Comparison: where srt's behaviour depends on the platform or runtime**

The same settings for the Anthropic Sandbox Runtime (srt) do not act identically everywhere.

*Operating system: Unix sockets.* Both macOS and Linux block them by default.

| Setting | macOS | Linux |
| --- | --- | --- |
| `allowUnixSockets` | Allowlist of paths, such as `["/var/run/docker.sock"]` | Ignored, as seccomp can't filter by path |
| `allowAllUnixSockets: true` | Allows all sockets | Disables seccomp blocking |

Linux blocking relies on seccomp filters for x64/arm64 only. Where seccomp isn't available, srt shows a warning and sockets are unrestricted.

*JavaScript runtime: forwarding the client's spelling.* `network.ambiguousRequestTarget` governs request targets that name another path once normalised, and its default is `"refuse"`. The value `"asSpelled"` forwards them unchanged and needs Node, or Bun 1.4 or later, since an older Bun's HTTP client resolves dot segments on the way out. It also leaves the caller responsible for a `filterRequest` callback that holds under every upstream reading, for instance `/public/../admin` read as `/admin`. The remaining value, `"normalize"`, sends the normalised form, which breaks a signature covering the path and can make an object store that treats `a/../b` as a key act on a different resource.

*JavaScript runtime: `TRACK`.* With `filterRequest` set, srt answers `TRACE` and `TRACK` with 405 before consulting the callback and records the refusal as a violation. In practice the parsers of Node and Bun 1.4 reply 400 to `TRACK` before the proxy sees it, and Bun 1.3 closes the connection without answering.

*JavaScript runtime: non-ASCII bytes.* Only Bun's listener for plain HTTP lets a byte outside ASCII through. It is percent-encoded on the wire and in `requestTarget`, the field that gives the callback the target as spelled.